Claude Opus models fall into three availability groups for keep-tail compaction, the Messages API beta in which older turns become a summary and recent turns are resent word for word.

- Opus 5.5, Opus 5 and Opus 4.8: every supporting platform.
- Opus 4.7: every platform except Microsoft Foundry (hosted on Azure).
- Opus 5.6 and Opus 4.6: every platform except plain Amazon Bedrock and Microsoft Foundry (hosted on Azure).

Amazon Bedrock (bedrock-runtime), a separate listing from plain Bedrock, includes all six.